A family history agent searches census indexes and ship manifests for hours, thinking between searches. Late in a session, old record dumps and earlier reasoning fill most of the conversation, and the developer trims messages with a fragile script.

Context editing on the Claude API was built for this: it provides strategies that manage conversation context automatically. It arrived in two steps. The beta launch on September 29, 2025 supported clearing older tool results and tool calls as a conversation approached token limits, which covers the stale census lookups. On October 28, 2025, it was expanded with thinking block clearing, which managed thinking blocks (the blocks holding Claude's reasoning) automatically. That strategy is named:

```
clear_thinking_20251015
```

The digits in the name read 20251015, although the release came on October 28. With both strategies, the trimming script has nothing left to cover.